Turning an OAuth access token into a credential that authenticates a bot as a Zoom user takes one request, provided the OAuth scope `user:read:zak` is in place. The app sends `Authorization: Bearer {access_token}` and reads the `token` field of the JSON that comes back. In the Zoom plugin's bot authentication reference, this Zoom Access Key (ZAK) comes from a GET on `/v2/users/me/token` with the query `type=zak&ttl=7200`.

```bash
curl -X GET "https://api.zoom.us/v2/users/me/token?type=zak&ttl=7200" \
  -H "Authorization: Bearer {access_token}"
```